Tomasz tests MCP servers from two machines: his laptop and a shared build box. He assumes that the OAuth tokens and client secrets he enters while debugging are protected the same way on both.

They may not be. The MCP Inspector (v2) puts secrets in the operating system's keychain when one exists. On a machine where the keychain can't be reached, such as a headless server or an SSH session with no D-Bus session, it switches to the file `~/.mcp-inspector/secrets.json` instead. That switch happens automatically, and the file is plaintext unless you supply a key. If his build box has no reachable keychain, Tomasz's secrets would land on disk unencrypted without him choosing that. Before entering credentials there, he should check whether a keychain is available and, if it isn't, give the Inspector a key.